Copying certificate authority (CA) replacement commands unchanged works for a Claude Enterprise MCP tunnel only if your install matches their defaults. Unless a step says otherwise, Docker Compose commands expect you to be in the install's deployment directory, and Helm commands use `values.yaml`. If you deploy through Argo CD, `kubectl apply` or Kustomize and find no instructions for your tool, use the Helm ones. Check the install name too: if yours differs, substitute it in each step and command for the default, `mcp-tunnel`.